**Q: We use customer-managed encryption keys. I take it the attestations we save in Security Center aren't kept by Anthropic?**

They are kept. An attestation is a person's recorded statement about a control on the claude.ai Security posture page, which is headed Security Center. For each control, Anthropic stores the latest attestation and any comment saved with it, up to 2,000 characters.

Anthropic stores attestations even when your organization uses any of these:

- customer-managed encryption keys
- zero data retention for Claude Code
- a HIPAA-ready Enterprise plan

A stored comment isn't visible through the Compliance API: Activity Feed activities never include it or show that one exists, and the results endpoint returns no comments.